Much of the cryptography an organization relies on sits inside purchased products. For that reason, a security team planning its move to post-quantum cryptography should also ask its vendors for their migration timelines. The advice comes from Anthropic's Michael Moore and appears in the seventh project of his article "Seven security projects for defenders to start now," dated December 18, 2026.